# Questions about MCP Apps on a network-hosted MCP Inspector

**I set `HOST=192.168.1.50` to reach the MCP Inspector from another LAN machine. Is an origin setting needed?**
No. The default origin allow-list tracks the bind host, so the Inspector accepts `http://192.168.1.50:6274` as it stands.

**The web UI works there, but MCP Apps do not. What is missing?**
Check the sandbox port. The MCP Apps sandbox is its own listener, separate from the web port, on `6275` by default. `MCP_SANDBOX_PORT` sets a different number. Off loopback, expose or forward that port together with the web port.

**Can I browse at an IPv6 address in brackets?**
MCP Apps will not render there. A bracketed IPv6 literal is not valid as a host-source in a Content Security Policy (CSP). Use a hostname or an IPv4 address.

**Why does the browser report mixed content once TLS is on?**
Unless configured otherwise, the Inspector advertises the sandbox as `http://<bind host>:6275`, and a page loaded over `https://` blocks that address. Behind TLS or a reverse proxy, give MCP Apps their public addresses:

```
MCP_SANDBOX_FULL_ADDRESS=https://inspector-sandbox.example.com/sandbox
MCP_APP_ORIGIN_FULL_ADDRESS=https://inspector-apps.example.com
```

The first variable sets the sandbox's address. The second applies to apps that declare `_meta.ui.domain`.

**Can those addresses reuse the Inspector's own origin, perhaps under a different path?**
They cannot. An address sharing the Inspector's origin is refused, so the sandbox address and the app-origin address each need a hostname or port of their own.